**`composer require` for the Anthropic PHP SDK and OpenTelemetry**

`composer require "anthropic-ai/sdk" "guzzlehttp/guzzle:^7"` installs the Anthropic PHP SDK together with `guzzlehttp/guzzle` under the constraint `^7`. It is the first command of OpenTelemetry tracing setup in PHP.

```bash
composer require "anthropic-ai/sdk" "guzzlehttp/guzzle:^7"
```

For an application that doesn't use the OpenTelemetry SDK yet, another command installs that SDK with a console exporter, which is then used to print spans:

```bash
composer require open-telemetry/sdk
```